A newsroom runs a fact-checking agent and has a short overnight slot in which the server may be down. The engineer's first plan is to unpack the new version during that slot, overwrite the old folder and delete the old images to free disk space.

With self-hosted Claude Managed Agents, the preparation belongs before the maintenance window. The engineer extracts the new release ahead of time and gives it a copy of the current settings. On Kubernetes, those are the server values file `cma-server-values.yaml` and each sandbox values file, such as `cma-values.yaml`. On Docker Compose, they are `.env` and `compose.config.yaml`.

The cleanup should wait as well. The old archive, the old images and the old settings are all kept for a rollback, so the newsroom works on copies and leaves the originals in place.